**Grading a whole class without starting over each time**

A teacher's gradebook assistant answers a string of related questions: class averages, then missing homework, then which students slipped since last term. The developer notices that every question starts from an empty workspace, and that each of 30 students is looked up in a separate script run.

The assistant uses programmatic tool calling on the Claude API with Claude Sonnet 5.5. In this feature, Claude writes Python that calls the app's tools inside a code execution container (tool version `code_execution_20260120` or later). Two habits improve its performance. First, reuse the same container across the related requests, which maintains state from one question to the next. Second, batch similar operations, such as the 30 student lookups, into a single code execution when possible. Monitoring container IDs shows whether the reuse is actually happening.